Late on a Friday, a startup's technical co-founder named Idris is signed in to his Claude Console account. His prototype still throws a Claude API connection error even though he has gone through the firewall, network, and VPN checks. He starts searching the web for a way to reach Anthropic.

No search is needed, because the Claude Console has a path to Anthropic's Support team built in. It takes two clicks:

1. Click your initials in the lower left corner of your Claude Console account.
2. Click "Get help."

For Idris, that means finding his own initials at the bottom left of the screen he already has open. Anyone who is in the Claude Help Center instead can reach the same Support team by clicking the message icon in the bottom right.